A member of a Claude Enterprise organization on usage-based billing can end up with no personal cap at all. This happens when there is no individual limit, no group limit and no seat-type default for them. Their spend is not unbounded, because the organization-wide limit and any pooled budget continue to count. Where a member has both a personal and a group amount, the personal one wins. These are the precedence rules for overlapping spend limits.